A protocol deviation, as Anthropic's clinical-trial-protocol skill defines it, is "any departure from protocol procedures, inclusion/exclusion criteria, or good clinical practice." The skill, a Claude Code skill in the anthropics/healthcare GitHub repository, places this definition at the start of Section 10.10 Protocol Deviations in the preliminary trial protocols it drafts, before sorting deviations into major and minor classes.